# How to Build a Plugin for Claude Cowork

When a team's workflow does not yet exist as a Claude Cowork plugin, the team can build one. A plugin packages what Claude needs for a specific job so that it can be installed as a unit.

**1. Understand the structure.** A plugin is a folder. It can include:

- skill files, which are Markdown files containing instructions
- slash commands
- subagents, for specialized tasks that need their own context and tool permissions
- a manifest that lists any MCP servers the plugin depends on

**2. Begin with one skill.** According to Anthropic's Claude Cowork product guide, most teams start with a single skill covering their most repetitive task and grow the plugin from there.

**3. Add a subagent when the job is large enough.** The guide describes teams adding a subagent once a job is big enough to warrant its own isolated context. A subagent is an assistant purpose-built for a specific kind of work. It runs in its own context window, separate from other work, with a custom system prompt, access to specific tools, and permissions that are independent.

**4. List the dependencies.** Any MCP servers that the plugin relies on are named in its manifest.

**5. Choose who can get it.** A plugin that a team has built can remain private to the organization, or it can be published to a marketplace where others can install it.